To find out which data sources and tools are ready in Anthropic's bio-research plugin, Claude is directed to list the tools available to it, which shows the MCP servers that are connected. The findings go into three groups: "Literature & Data Sources", "Drug Discovery & Clinical" and "Visualization & AI". The researcher is then told what is connected and what still awaits setup. This check belongs to the plugin's `start` skill, where it is the second step.